Omar, a freelance grant writer, wants Claude to follow his formatting preferences whatever he is working on: proposals, client emails, budget notes. His workaround has been to copy the same paragraph of preferences into each packaged workflow he builds.

He can add that paragraph once, as a standalone skill. In Claude, a skill is knowledge or a workflow that shapes how Claude works, and it can be as short as a few lines on formatting. A connector links Claude to a tool. Both often ship inside a plugin, which is a group of files for one specific job, but they can also live outside plugins. For personal context that applies across everything Omar does in Claude and isn't tied to one plugin, he can add a skill or a connector by itself.